Besides the Claude API and Claude Models on Google Cloud (Anthropic managed), three platforms carry preserved thinking for the complete model set through the Messages API. Preserved thinking governs which previously returned thinking blocks a model can use, and the set is Claude Haiku 5.5, Sonnet 5.5, Sonnet 5.6, Opus 5.5, Opus 5.6, Mythos 5.1, Fable 5.1, Mythos 5.2, and Fable 5.2. The three are Microsoft Foundry (hosted on Anthropic), Claude Models on Google Cloud (Google managed), and Amazon Bedrock (bedrock-runtime).